A trust and safety specialist at a software company is comparing how AI providers analyze usage. Her notes say that Anthropic's analysis can never be traced to an account, and she wants to confirm that before presenting to her team.

The note needs a correction. Anthropic uses Clio, its usage analysis system, in more than one form. A different, safety-focused version of Clio serves to improve Anthropic's safety systems, and the results from those runs can be linked back to individual accounts. Anthropic protects them with strict access controls that limit viewing to a small number of authorized staff.

Her slide should therefore say that account linkage is possible in safety-focused Clio runs and that restricted access is the safeguard there. The focus on broad patterns, with no analysis of specific individuals or customers, belongs to Clio's research and aggregate usage analysis.